**Why an older API version still returns 400 on Claude 4.7 and later**

Staying on a Claude API version older than `2026-10-21` does not guarantee that custom parameter values are accepted. Claude 4.7 and later models, along with Claude Mythos Preview, answer with a 400 error when certain request parameters differ from their defaults. An application that upgrades to one of these models can hit the error without changing its API version. The parameters in question are `temperature`, `top_p` and `top_k`.